Services, teams, components, customers and users are examples of what an organisation may model in incident.io as catalog types and entries, and the list is open to whatever else the catalog models. These types and entries have attributes, and references link them to one another. Within the incident.io plugin for Claude, this material belongs to the skill named `catalog`.